**I have a KMS ARN. How does Anthropic's Admin API find out about it?**

*New to this, so I don't know what the feature is called.*

The feature is customer-managed encryption keys (CMEK), and the Admin API calls your key an external key. You register it with `external_keys.create`, giving it a display name, a `geo` value and a `provider_config` that names AWS and holds the ARN. In the Python SDK:

```python
key = client.beta.organization.external_keys.create(
    display_name="prod-key",
    geo="us",
    provider_config={"type": "aws", "kms_arn": "arn:aws:kms:..."},
)
```

Registration is the first of three steps. Afterwards you validate with `external_keys.validate(key.id)` and attach the key to a workspace with `workspaces.update("wrkspc_...", external_key_id=key.id)`. On Claude Platform on AWS the client differs and there is no validate step.